The `rating` field in the Compliance API's Security posture results response groups several `status` values, so counts by `rating` need a second look at `status`. The `passed` rating includes every control with an accepted risk in effect, marked `failed_check_accepted_risk` or `attested_accepted_risk`. The `not_attested` rating includes `attestation_not_enabled` entries, which the Security posture page displays as Descriptive. The `descriptive` rating can conceal a control that could not be read, whose `status` is `not_evaluated`.